Ravi is writing a small checker that his team runs over its Claude tool configurations before deploying. He needs to know which optional extras each kind of entry may carry.

In the Claude Messages API `tools` array, custom tools, the bash tool and the code execution tool all accept an optional `allowed_callers` array. Its permitted values are `"direct"`, `"code_execution_20250825"`, `"code_execution_20260120"` and `"code_execution_20260521"`. All three kinds also accept an optional `cache_control`. The optional `input_examples` field, an array of objects, is narrower: custom tools and the bash tool accept it, and the code execution tool definitions have no such field.

```json
{
  "name": "get_stock_price",
  "allowed_callers": ["direct", "code_execution_20260120"],
  "input_examples": [{ "ticker": "AAPL" }],
  "input_schema": {
    "type": "object",
    "properties": { "ticker": { "type": "string" } }
  }
}
```

Ravi's checker can flag `"code_execution_20250522"` as a caller, since that tool version is not among the four values.